**Q: When I try out my custom skill through the Claude API in Python, should I send a tool along with it, or is the skill reference the whole story?**

The tested pattern sends both. In the Claude Cookbook custom Skills tutorial (October 15, 2025), the `test_skill` helper, which runs a prompt against an uploaded skill, includes the code execution tool in the same `client.beta.messages.create` request as the skill. The skill goes in `container`, and the tool goes in `tools` with type `code_execution_20250825` and name `code_execution`.

```python
response = client.beta.messages.create(
    model="claude-sonnet-5-5",
    max_tokens=4096,
    container={"skills": [{"type": "custom", "skill_id": skill_id, "version": "latest"}]},
    tools=[{"type": "code_execution_20250825", "name": "code_execution"}],
    messages=[{"role": "user", "content": test_prompt}],
    betas=["code-execution-2025-08-25", "files-api-2025-04-14", "skills-2025-10-02"],
)
```

Here `client` is an Anthropic Python SDK client, and `skill_id` is the `id` returned when the skill was created.